**Allow the request** and **Block the request** are the two **Mode** values that end shadow mode in Claude Enterprise Inference hooks. Shadow mode is the state in which the organization's AI security server returns verdicts on live traffic but a deny blocks nothing. Setting **Mode**, under **Failure handling**, back to either value leaves that state. The server's verdicts are enforced again once enforcement is on, meaning the **Enforce verdicts** switch, and from then on a deny blocks the request.